**`ZoomVideoSDKSessionContext`: required and optional fields**

`ZoomVideoSDKSessionContext` is the structure passed to `joinSession` in the Zoom Video SDK for Windows. Three of its string fields are required: `sessionName`, `userName` and `token`, the last of which is a JWT token. `sessionPassword` is optional. The Windows API reference in the partner-built Zoom plugin, kept in Anthropic's knowledge-work-plugins repository, marks them this way:

```cpp
const zchar_t* sessionName;          // Required
const zchar_t* sessionPassword;      // Optional
const zchar_t* userName;             // Required
const zchar_t* token;                // Required: JWT token
```